A warehouse reordering tool lets Claude call a `create_order` function with an item code and a quantity. The developer worries about arguments that don't match the shape the function expects, so she has wrapped it in home-made checks that reject a malformed call and ask Claude to try again.

The Claude Platform feature for this need is strict tool use. It enforces JSON Schema compliance on Claude's tool inputs, which are the arguments Claude supplies when it calls a tool. JSON Schema is a format for describing the structure that JSON data must have. She describes the inputs of `create_order` in the tool's schema and uses strict tool use so that Claude's inputs comply with it.

Strict tool use concerns what Claude sends to a tool. What the tool sends back is a different matter, handled by formatting a `tool_result` response.